The cowork-plugin-customizer skill in Anthropic's knowledge-work-plugins repository tells Claude how to find the plugin it has been asked to customize. The command searches both mounted plugin directories for a directory whose name contains the plugin's name:

```
find mnt/.local-plugins mnt/.plugins -type d -name "*<plugin-name>*"
```

Once the directory is located, the skill has Claude read the plugin's files to understand its structure before making any changes.